**Dangerous commands that slip past a literal string check**

Commands such as `rm -fr`, `rm -r -f`, `dd` and `mkfs` all get through a hook that looks only for one fixed string. The first two are rearrangements of the flags that the match does not recognise, and the last two are dangerous commands it never looks for. Such a check is also blind to context and takes bash scripting knowledge to write. The plugin-dev hook migration guide for Claude Code plugins makes these points about a command hook (a hook that runs a script) built on this test:

```bash
[[ "$command" == *"rm -rf"* ]]
```